Students can use AI just as their teachers can, and that makes honest assessment a challenge. One response is for the educator to become fluent with AI and use that fluency to design assessments that promote authentic learning. This is the position on academic integrity taken by the AI Fluency for Educators course from Claude Academy, in its lesson "Applying AI Fluency to learning materials and assignments."